A live-captioning tool sends Claude API requests with `speed: "fast"` and a `fallbacks` setting. Its developer is writing her own retry for declined requests and plans to clone the original, change the model and attach a credit token to redeem fallback credit.

Two fields need attention in the clone. She deletes `speed: "fast"` unless she has fast mode on the fallback model, the model that takes over the refused request. She also removes `fallbacks`, which must not accompany a credit token.

She should resist tidying anything else. A retry that redeems credit is matched against the refused request, and it may change only what the rules on fields that must match allow. Removing earlier `thinking` blocks, for example, fails the match.